# Sizing the continuation of a paused turn

Before continuing a paused turn in the Claude API, a developer can find out how many tokens the continuing request holds without spending the token that resumes it. The block represented by that token is part of the total. For every field that the counting endpoint accepts, the request has to agree with the one that was paused. This is done by including the `resumption` parameter in a call to the beta `POST /v1/messages/count_tokens` endpoint.